**A chatty newcomer writes:** "So here's my plan with Claude Managed Agents: I keep my own prompt vague and let the coordinator spell out the details when it hands work to each subagent. With tool permissions set to `auto`, those handoff notes count as my instructions, don't they?"

**Expert reply:** They don't. In a multiagent session (beta), nothing inside a subagent's thread is treated as your intent. Your client never posts messages there, and what the coordinator writes to the subagent doesn't qualify. Put your wishes on the primary thread, in `user.message` text or a `user.define_outcome` description. Be aware that the handoff notes aren't invisible either: the server can read text that isn't intent, and it may influence whether a call is allowed, in either direction.